**Annotated snippet: mapping `/memories` to a folder per user**

A tutoring app written in Python serves many students through the Claude API memory tool, a client-side tool with which Claude works on files under `/memories`. Client-side means that the developer's implementation decides where the files are stored. The function below is application code that the app's tool handler calls before touching a file.

```python
from pathlib import Path

COMMANDS = {"view", "create", "str_replace", "insert", "delete", "rename"}

def resolve(command, memory_path, user):
    if command not in COMMANDS:
        raise ValueError("unknown memory command")      # (1)
    if not user.is_authenticated:
        raise PermissionError("sign-in required")       # (2)
    root = (Path("/data/memory") / user.id).resolve()   # (3)
    target = (root / Path(memory_path).relative_to("/memories")).resolve()
    if not target.is_relative_to(root):
        raise PermissionError("outside this user's directory")
    return target
```

1. The memory tool supports exactly these six commands, which cover creating, reading, updating and deleting files.
2. Authentication belongs in the tool handler. Helper classes or functions for the backend exist in the Python, TypeScript, Java and C# SDKs, but the reference implementations have no built-in access control.
3. A multi-user system needs per-user memory directories. Here each student's `/memories` maps to a separate folder, so one student's `view` or `delete` never reaches another's files.

The snippet settles who can reach a file, and the contents need their own review. Treat personally identifiable information (PII) with caution, and check data privacy regulations (GDPR, CCPA) before persisting user data. Secrets get no such case-by-case judgment: API keys, passwords and tokens are never stored in memory files.